**Models served from a different region**

An LLM gateway (your organization's proxy between Claude Code and the model provider) in front of Google Cloud's Agent Platform may serve some models from a region that differs from `CLOUD_ML_REGION`. If `CLOUD_ML_REGION` is `us-east5` while one model is served from `europe-west1`, Claude Code has to be given that model's region separately. Each such model needs its own override, taken from the `VERTEX_REGION_CLAUDE_*` family of environment variables. A PowerShell example:

```powershell
$env:VERTEX_REGION_CLAUDE_4_6_SONNET = "europe-west1"
```